Amara inherited a set of Ruby scripts that issue API keys, edit workspaces, pull spending reports and send product photos to Claude. They are pinned to SDK version 2.11.0, and she wants each script to recognize more of its failures by name.

Two November 2026 releases of the Anthropic Ruby SDK added relevant error codes. Version 2.12.0, released on 2026-11-20, added `image_dimensions_too_large`, which is the one for her photo script to watch.

Version 2.15.0, released on 2026-11-30, added three more things:

- the `api_key_requester_unconfirmed` error code, in the Admin API
- the `user_profile_cleared` error code, for workspace updates
- error codes for cost report size limits

Moving the scripts to 2.15.0 or later gives Amara all of these at once, and she can then add a branch for each code in the script that it concerns.